`invited_at`, `expires_at` and `accepted_at` are the three timestamp fields in the example response of Get Invite, the Claude API's beta endpoint for retrieving an organization invite by ID. Each one is a JSON string in that example, combining a date and a time, as this excerpt shows:

```json
{
  "accepted_at": "2019-12-27T18:11:19.117Z",
  "expires_at": "2024-11-20T23:58:27.427722Z",
  "invited_at": "2024-10-30T23:58:27.427722Z"
}
```